**`tool_removal` blocks and related tool checks for Claude Sonnet 5.6**

`tool_removal` blocks are the way to remove tools mid-conversation on Claude Sonnet 5.6. Using them is a Messages API migration step for every starting model, alongside testing agents that clear tool results. Code from Claude Sonnet 4.5, Sonnet 4, or Haiku 4.5 has two more steps: check how it parses tool input, and remove beta headers that Claude Sonnet 5.6 doesn't need, such as `context-1m-2025-08-07`.